**I edited a channel's instructions in Claude Tag admin settings, and a teammate edited them through the Configure link in Slack. Are those two separate sets that Claude combines?**

No, there is only one set. The **Channel instructions** field on the channel's page in Claude Tag admin settings (`claude.ai/admin-settings/claude-tag`) and the channel's Configure page, which opens from the footer of Claude's channel replies, both write to the same instructions.

An edit you save as an admin is visible to your teammate on the Configure page, and what your teammate saves there is visible on the channel's page in admin settings. Either location shows you the current text.